Prosper Global's CARM team, which handles the organization's Community Accountability Reporting Mechanism, noticed early in its testing that Claude sometimes gave a different severity grade when the same feedback case was run a second time. The team then refined the grading definitions and the guidance it supplied to Claude. After that change, the classifications were more consistent and more accurate, according to the Claude case study on Prosper Global.